Get Tunnel Certificate, a deprecated Claude Admin API endpoint for MCP tunnels that will be removed after a migration window, has an example response with recognizable identifying values. Its `type` is `"tunnel_certificate"`, the certificate `id` begins with `tcrt_`, and `tunnel_id` begins with `tnl_`. The excerpt below keeps only those three fields:

```json
{
  "id": "tcrt_01JmWq4ZxnBvR7tKpY2sLdH9",
  "tunnel_id": "tnl_01Hx9Kp2RtQvMn3sWbYdLcF8",
  "type": "tunnel_certificate"
}
```